The owner of a small gear-cutting business doubles as its buyer. He has collected bids for heat treatment and wonders whether the assistant's favoured supplier is now on file as the chosen one.

With the `supplier-quote-request` skill in Claude for Manufacturing, nothing is chosen yet. The plugin's `approval-gates.md` file divides the work this way: "The skill recommends; the buyer selects."

A selection is recorded only when three things hold. The owner must state his choice after the comparison of bids was on screen. He must name a supplier that appears on that comparison. He must also give a name to record the decision under. These conditions follow the plugin's wider rules that a yes reaches only what a person could see when they said it, and that the name on an approval is the one the person gave, never one taken from the session account or an email address.